**Exporting Cowork events without prompts, responses or tool inputs**

A Team or Enterprise organization that wants only metadata in its Cowork OpenTelemetry events combines three measures. At the organization level, it saves a selection with no checkbox chosen under Content capture, where those checkboxes are available. On every device, it sets the managed key `otlpContentCapture` to the empty list `[]`. It also keeps Claude Desktop at version 1.26832.0 or newer, since versions before 1.15962.0 ignore both settings and can send content. Work that began before the change may keep its content for a while.